**Q: Do I have to prescribe a reading method for the subagent that studies my Claude app's eval failures, and where does its reasoning end up?**

No fixed method is needed. In eval hill-climbing, this analyzer subagent scans the train-split scores to choose which transcripts to open, then reads however it likes. It might sort by the target metric, diff low scorers against high scorers, correlate across metrics, or look for cases stuck flat across rounds. What is fixed is the deliverable: a proposed change and a short rationale that cites the specific traces motivating it. Save that rationale to `vN/change.md`, in the directory of round N, so each round's change is tied to its evidence.